**Q: I sent one of our own team's requests through the workspace where we turned on Enterprise Frontier Safeguards for customers and got a 400 with `storage_not_approved`. I thought any request from our org would be fine there?**

It isn't meant for that. When you offer Enterprise Frontier Safeguards (EFS) to customers on Claude Platform, don't send your own requests through the workspace with EFS on. Your own request is one of the known causes of this 400 approval error.

If the same kind of error appears on a customer's traffic, confirm that the request carries an approved user profile ID. Both checks also apply to the related codes `human_review_exemption_not_approved` and `access_transparency_not_approved`, all reported in `error.details.error_code`.